The conversation of a Claude Managed Agents session is an event stream that runs in both directions. Going in, the client sends events such as `user.message` or `user.tool_confirmation`. Coming out, the session produces events, for example `session.error` when an error occurs. The session itself, served at `/v1/sessions`, is a stateful interaction with a pre-created agent.